# Decision guide: Linked account and Scope for a Claude Developer API key

A Developer API key is the secret that code uses to call the Claude API. Two settings in the Claude Console's **Create key** dialog decide whose identity the key carries and where it works.

## Who should the key act as?

The **Linked account** setting answers this question, and the answer fixes the key's type.

- **The key should act as you.** Select your own name, which the dialog marks **(you)**. The result is a personal key.
- **The key should act as a service account.** Select the service account to get a service account key. This option is open only to organization admins, so anyone else has to ask an admin to create the key.
- **The key should be tied to no account.** Selecting **Not linked** produces a legacy workspace key. Avoid this type when you build a new integration, and use one of the two types above.

## Where should the key work?

The **Scope** setting names the workspace that the key operates in.

- **One workspace is enough.** Pick that workspace as the scope.
- **Several workspaces are involved.** Pick **Organization**. This choice adds a duty for the calling code: every Claude API request sent with the key has to identify a workspace in the `anthropic-workspace-id` header.

For example, an organization admin preparing a new service that works across two workspaces under its own identity would link a service account, choose **Organization**, and make sure that each request carries `anthropic-workspace-id`.